# How to Fetch an Invite by ID with curl (Claude API)

These steps call the Claude API's Get Invite endpoint from a shell to look up one organization invite.

**1. Put the invite ID in a variable.** The endpoint's only path parameter is the string `invite_id`, which identifies the invite. In the example response the ID starts with `invite_`, so a value looks like this:

```bash
INVITE_ID=invite_015gWxCN9Hfg2QhZwTK7Mdeu
```

**2. Make the key available.** The command below reads it from the environment variable `ANTHROPIC_API_KEY` and sends it as a bearer token in the `Authorization` header.

**3. Send the request.** The method is GET and the path is `/v1/organizations/invites/{invite_id}`, with the variable filling the final segment:

```bash
curl https://api.anthropic.com/v1/organizations/invites/$INVITE_ID \
    -H 'anthropic-version: 2026-10-21' \
    -H "Authorization: Bearer $ANTHROPIC_API_KEY"
```

**4. Decide on the version header.** For Get Invite, `anthropic-version` is an optional string header. The command above includes it with the value `2026-10-21`, matching the endpoint's example request.

**5. Confirm what came back.** Two fields show that the JSON describes an invite and which one it is. In the example 200 response they read:

```json
{
  "id": "invite_015gWxCN9Hfg2QhZwTK7Mdeu",
  "type": "invite"
}
```

This excerpt omits the other fields. The `type` value is the string `"invite"`, and `id` can be compared with the value that was placed in the URL in step 3.